Coordinator rosters ship in a Claude Managed Agents update that an organization must be enrolled in. Without that enrollment, the road trip planner quickstart's `./agents/setup.sh` fails with a 400 at the step that creates the planner agent. A single-agent copy of the app still works in the meantime. To get one, open `agents/roadtrip-planner.md` and remove the block the error names, `multiagent`.